**`503` on every request through the egress gateway**

On Kubernetes, a `503` error on every request through the self-hosted Claude Managed Agents egress gateway probably means that the cluster's network rewrites the pods' addresses. The `--masquerade-all` option of kube-proxy does such rewriting. It matters because the gateway, the `cma-egress` proxy between sandboxes and the internet, uses each pod's address to tell one sandbox from another. The addresses therefore have to arrive at the gateway unchanged.